An agent on claude-sonnet-5-6 can stop early even though its token allowance has room left. One cause lies in the client: it resends the whole conversation on every request and also subtracts its own count from the figure it passes forward. The model is then told it has less than it really has, so the countdown shrinks too quickly. That forwarded figure is `remaining`, which holds the remainder from a prior request and equals `total` if omitted. It is the optional third field of `task_budget`, next to `type` and `total`, in the Claude API's task budgets beta (header `task-budgets-2026-03-13`).

```python
"task_budget": {"type": "tokens", "total": 100000}  # remaining defaults to total
```